**Comparing spend across service tiers**

An organization that wants to see how `batch` spend compares with `standard` spend can ask the Claude API for per-tier cost by grouping on `service_tier`. To drop the other tiers (`flex`, `flex_discount`, `priority` and `priority_on_demand`) from the result, it lists only the wanted ones in the `service_tiers[]` filter. Both options are part of `GET /v1/organizations/analytics/cost`, named Get Cost By Dimension, which is in beta and not offered to organizations with HIPAA readiness enabled.

```http
GET /v1/organizations/analytics/cost?starting_at=2026-09-01T00:00:00Z&group_by[]=service_tier&service_tiers[]=batch&service_tiers[]=standard
anthropic-beta: analytics-usage-cost-2026-08-24
```